**`mcp-client-2026-11-21` must be the only MCP beta header**

Sending `mcp-client-2026-11-21` enables the version of the MCP connector (beta) that supports pinned tool lists and images from Model Context Protocol (MCP) tools. A Messages API request that pairs it with any other `mcp-client` header gets a 400 error. The following header fails for that reason:

```
anthropic-beta: mcp-client-2026-11-21,mcp-client-2026-09-15
```

Beta headers that belong to other features can still accompany it.